The provider behind a nonprofit's gateway doesn't run safety reviews for the model that staff use. The nonprofit's only IT person wants Claude Desktop on the staff laptops to avoid requesting them.

The laptops are configured by a Claude apps gateway, the gateway server included with Claude Code. There, **Server-side Auto mode checks** can't be turned off, so sessions ask the provider to review Claude's actions in Auto mode. The way to avoid the review is to turn off Auto mode itself.

He sets `autoModeEnabled` to `false` in the `desktop` block of each policy that serves the devices. This turns Auto mode off in Claude Desktop for everyone that the policy serves, so he checks whom each policy covers first.

One case remains: in Claude Desktop 19.28495.1 or later, sessions in the Claude tab in **Manual** mode still ask for the review.